**Q: If an ownership clause could honestly go either way, am I right that the ip-legal review leaves the call to a lawyer?**

Yes. The `ip-clause-review` skill in the ip-legal plugin of anthropics/claude-for-legal gives Claude what it calls a decision posture. When a clause could be read to allocate IP to either party, Claude is told to flag it for attorney review and to surface the factors cutting both ways. The instruction ends with a firm rule: "Never silently decide a subjective allocation question." The memo should therefore lay out the competing factors for the attorney rather than pick one reading without saying so.